Anyone at [your organization] is the audience setting in Share that makes a Claude design system available to the whole organization. Only an owner of the organization can set it. The design system's creator first invites that owner from Share and gives them Owner access. The owner then picks Anyone at [your organization] and confirms, after which the design system is in every teammate's + > Design system menu. For people who aren't organization owners, this option and Default design system are both grayed out. Design systems are in beta on Pro, Max, Ultra, Team and Enterprise plans.